Long reasoning can use up all of `max_tokens` in a Claude Messages API request before the answer begins. One remedy is a higher limit. The other is to have Claude spend fewer tokens on the response, accepting less depth for a faster and cheaper result without moving to a different model. The same control is the better first step for a developer tempted to turn thinking, Claude's pre-answer reasoning, off altogether. On Claude Platform, that control is named effort.